**Rewriting the prompt won't help here**

"I'll list the files now," the agent says, and then nothing happens. A developer making a photo-archive sorting agent on the self-hosted Claude Managed Agents Docker Compose stack has reworded the instructions three times, assuming that the prompt is at fault.

The prompt isn't the issue. On this stack, tools run through workers, the processes that run each session in a sandbox container of its own. When an agent replies but its tool call never finishes, no worker is polling the session's environment. The workers' log is where to look:

```bash
docker compose logs sandbox
```

She runs it in her `docker compose` terminal. One cause that appears there is a worker that exited because it couldn't reach the Docker daemon's socket. If the workers turn out to be running, all 10 of them may be taken by other sessions.